**I figured every Claude model used `"disabled"` to switch off thinking, but that doesn't seem to be the value for Claude Sonnet 5.5. What should I send, and will thinking blocks vanish completely?**

Send `thinking.type` as `"between_tools"`. That is the value Claude Sonnet 5.5 takes on the Messages API, at `high` effort or lower. A model accepts only one of the two off values or neither, so `"disabled"` belongs to other models such as Claude Haiku 5.5.

Thinking blocks won't disappear in every case. Under `"between_tools"`, Claude Sonnet 5.5 does no reasoning up front, but its progress updates still arrive as thinking blocks, so code that parses responses should be ready to meet that block type. A request that includes no tools returns only text.